To turn an accepted idea into something engineers can plan against, a product owner can ask Claude for four things in one prompt. Claude should read intent.md (the markdown proto-spec of the idea) and write a requirements and design spec for the existing codebase. It should apply its available skills so the result follows brand guidelines, security policies and UX standards. It should document the result as spec.md, ready for engineering. It should also describe concerns, "especially where you cannot satisfy contradicting policies." These requests make up the example Design-stage prompt in Louis Claxton's "The AI-native SDLC playbook," which Anthropic published on August 21, 2026.